Each person who works with the agent adds to what it remembers, so its memory builds up over time from the whole group instead of from one individual. This behavior is shared memory, a capability that Claude Academy's course Building Effective Human-Agent Teams attributes to multiplayer agents, the AI agents that operate under an identity of their own.